# Troubleshooting: the `type a message to continue` toast appears while a Claude Code mod is running

**Symptom.** In an interactive Claude Code session, the user sees a toast reading `type a message to continue`, and something a mod tried to do didn't happen.

**Cause.** The user stopped a running turn, for example with Esc or **Stop**. From then until the user's next input, such as a message at the prompt, calls from a mod that start new work in the session are refused. The result carries the reason `the session was stopped and nobody has sent input since`. For the calls below, this handling needs Claude Code v2.1.304 or later; only `$.prompt.submit` and `$.command.run` are exempt from that version requirement.

**Find the call.** The toast can follow a refusal of certain `$.session.send` and `$.tool.call` calls in the mods API. Both resolve with a result, so inspect the returned object, where `<reason>` is the string above.

- A message to a subagent that has finished, sent with `$.session.send`, returns `{ isDelivered: false, reason: 'Agent "<id>" was not resumed: <reason>.' }`, with the subagent's id as `<id>`.
- A message to an agent team teammate returns `{ isDelivered: false, reason: 'Teammate "<name>" was not messaged: <reason>.' }`, with the teammate's name as `<name>`.
- A `$.tool.call` of Monitor, of CronCreate, or of Bash with `run_in_background: true` returns `{ deny: '<tool> was not run: it starts background work, a schedule or a goal, and <reason>' }`, with the tool's name as `<tool>`.

**What to rule out.** A subagent that is still running receives its message, so a send to a running subagent isn't the refused call.

**Fix.** Refusals end once the user sends input. The mod keeps the refused call's arguments and makes the call again from a `turn.complete` hook.